People using a chatbot, an interactive application, or a real-time system expect to see some response quickly after they send a message. A developer building such a product on Claude can gauge that responsiveness by measuring how soon the model generates the first piece of its output after receiving the prompt. This measurement is known as time to first token (TTFT).